# Configuration review: approvals, connectors, and sharing in a Claude Team organization

An owner running the unified Claude experience (Chat and Cowork unified) wrote down four assumptions about the organization's settings. A colleague reviewed them.

**"Allow 'Always allow' for connector tools is off, so Claude asks before every tool call."**
This overstates it. The setting, in Organization settings > Capabilities, removes the "Always allow" choice only for connector tools that can make changes. Read-only tools are untouched, and Claude might edit a doc in Claude Docs without asking. Scheduled tasks, and tasks on a member's computer in Automatically approve mode, fall outside it. For scheduled tasks in the cloud, set the tool itself to Always ask or Blocked. Those connector policies live in Organization settings > Connectors, and Anthropic enforces them on every connector call, outside the cloud environment.

**"One switch handles all approval modes."**
There are separate switches in Capabilities. Turning off Allow "Automatically approve" mode takes "Automatically approve" out of users' mode selector. Turning off Allow "Skip all approvals" mode blocks "Skip all approvals" for scheduled tasks and the built-in browser. To disable scheduled tasks that run remotely, turn off Scheduled tasks.

**"With a connector enabled, Claude can move files in and out."**
That is not the default. File uploads to connectors and File downloads from connectors, both in beta under Connectors, control sending files to connected apps and saving files from them. Each is off until turned on.

**"Share chats is on, so every chat can be shared."**
A chat that has used its cloud environment also needs Share cloud sessions. Both settings are in Organization settings > Data and privacy, and both must be on.